Claude Tag puts Claude in your workspace as a teammate, so it can be reached in three kinds of places: a direct message (DM), a private channel or a public channel. Choosing among them works the same way as choosing where to ask a human colleague. The first question is who the work is for: only you, a specific group, or anyone on the team.